**Architecture sketch: three content paths for a cited help desk on the Claude API**

A bicycle retailer's help desk answers questions with `claude-opus-5-6` through the Messages API and shows a source beside each claim. Its material reaches the request by three routes.

**The repair manual.** This PDF is needed in many requests, so it is uploaded once through the Files API. Each request then references it by `file_id`, the `id` returned by the upload.

**Retrieved articles.** A retrieval-augmented generation (RAG) pipeline picks articles for each question. These go in as search results, which are first-class content blocks with built-in citation support.

**The returns checklist.** It is sent as a custom content document, in which each text block is one citable chunk. The Python SDK call below combines the manual and the checklist:

```python
response = client.messages.create(
    model="claude-opus-5-6",
    max_tokens=1024,
    messages=[{
        "role": "user",
        "content": [
            {
                "type": "document",
                "source": {"type": "file", "file_id": file_id},
                "title": "Repair manual",
                "citations": {"enabled": True},
            },
            {
                "type": "document",
                "source": {
                    "type": "content",
                    "content": [
                        {"type": "text", "text": "Keep the original box"},
                        {"type": "text", "text": "Remove the pedals"},
                    ],
                },
                "title": "Returns checklist",
                "context": "Steps given to online customers",
                "citations": {"enabled": True},
            },
            {"type": "text", "text": "How do I pack a bike for return?"},
        ],
    }],
)
```

The prompt follows the documents as a text block. The `context` field describes its document and will not be cited from.

A citation of the checklist has `type` `content_block_location`. With `start_block_index` 0 and `end_block_index` 1, it covers only "Keep the original box", since the start is 0-indexed and the end is exclusive. Its `document_index` is 1 in this request, because the manual occupies index 0.